The dcf-model skill in Anthropic's financial-services repository tells Claude not to build a Discounted Cash Flow model end-to-end. Claude is to stop and confirm with the user at five points: the raw inputs block (revenue, margins, shares, net debt) after data retrieval, the projected top line and growth rates, the full free cash flow schedule, the WACC (weighted average cost of capital) calculation and its inputs, and the equity bridge from enterprise value (EV) to equity value to per-share value after terminal value and present value. The skill explains that a wrong margin assumption found after the sensitivity tables exist means rebuilding everything downstream.